"AI Fluency for pK–12 educators" is a Claude Academy course that builds on Anthropic's "AI Fluency: Framework & Foundations" course and adapts it specifically for the pK–12 educator context. Three features of that context create unique considerations for AI collaboration: limited resources, accountability to multiple stakeholders, and mission-driven work. The adaptation was made in partnership with Teach For America.